**Q: I'm a Claude Tag channel manager adding a credential for a service. Do I also need to get its host allowed in the bundle's domain list?**

No separate step is needed for that host. When a channel manager adds a credential to the channel's access bundle, Claude also allows the host that the credential uses.

That is the only way you can affect the bundle's domains. Channel managers, an Enterprise plan role for setting up Claude in specific Slack channels, can't change the bundle's domains or rules in any other way. If you need a domain entry that isn't tied to a credential you're adding, go to an Owner or a Claude Tag admin, a member whose custom role has the **Claude Tag Admin** permission and who can edit bundles' domain entries.